Validate Plugin Marketplace Archive (`POST /v1/organizations/plugin_marketplaces/validate_archive`) authenticates with an Admin API key that carries either the `read:plugins` scope or the `write:plugins` scope. Two other scopes, `read:org_audit` and `read:compliance_org_data`, do not grant access to it. The endpoint belongs to the Plugins API for Claude Enterprise organizations and checks whether a zipped plugin marketplace would synchronize into claude.ai.